Game developer Rafael presses `←` to move his Claude Code session to the background, but the session stays put and a notice starting with `Cannot open agents` appears.

Something he queued while Claude was working can't move with the session. The fix is to get that entry out of the queue and then press `←` again. How depends on the entry:

* **Commands and `!` shell commands:** wait for them to run at the end of the turn, or take them back with `Up` from the first line of the input box and clear the box. A `!` shell command can't be taken back while anything else is queued, so in that case waiting is the option.
* **Messages that can't move,** such as one with an IDE selection attached: wait until Claude has read them.